Triage day at a screenwriting-assistant startup turns up an odd ticket. The app rewrites one recent exchange before resending the history, yet most of the script still comes back as cached tokens. Is it urgent?

Cache diagnostics on the Claude Messages API helps rank it. After the app passes a real `previous_message_id` in the `diagnostics` object, a response may carry a `*_changed` type in `cache_miss_reason`, such as `messages_changed`, while `usage.cache_read_input_tokens` stays high. That pairing means the change came late in the prompt, and an earlier `cache_control` breakpoint (a marker for where a cached prefix ends) still hit. The combination is rare. It is worth fixing but low impact, so it can wait behind turns that show a change with low or zero reads. For `messages_changed`, treat history as append-only and echo assistant `content` back verbatim.